In the Anthropic Ruby SDK, `client.messages.stream` takes `model:`, `max_tokens:` and `messages:` and returns a stream object in place of a finished reply. The object carries helper methods, among them `text` for the text pieces and `accumulated_message` for the final message. It is the call for displaying a Claude API reply while the reply is still being generated. Below, `client` is the SDK client.

```ruby
stream = client.messages.stream(
  model: :"claude-opus-5-6",
  max_tokens: 64000,
  messages: [{ role: "user", content: "Explain how tides work" }]
)

stream.text.each { |text| print(text) }
```